To fit practice questions to a particular candidate, Claude needs that person's bar jurisdiction, weak subjects, prep course and exam format, which may be NextGen, traditional UBE or state-specific. A stated jurisdiction means each question is labeled with its governing rule body and divergences are called out explicitly. An unstated exam format stops the work until the exam-type gate, which asks the student about it, has run. All four items are read from `~/.claude/plugins/config/claude-for-legal/law-student/CLAUDE.md` by bar-prep-questions, a skill in the law-student plugin of Anthropic's claude-for-legal repository.